A Claude for Government tenant may need usage and estimated cost for all of its organizations, with none left out. Organizations can otherwise be excluded from tenant usage keys (beta) by their own **Config** settings, and a request covering one returns a 400 error. Locking the setting on at the tenant level removes those exclusions. The administrator does this on the tenant **Config** page by setting **Tenant usage keys** to **Must use this value** and saving.